A typical chat application built on Claude with AWS Bedrock (Amazon Bedrock) has its own server between the browser and the model. When a user types a message such as "Define quantum computing" into the web interface and clicks send, the text travels first to that application server. The server is the component that then makes the request to AWS Bedrock. In this arrangement the browser does not contact AWS Bedrock itself; its part is to submit the message to the server.